**Matching the problem to the tool: two builds from Tribe AI**

Tribe AI, which builds AI products and agents for large enterprises, described two projects in Anthropic's case study that answer different problems. CEO Jaclyn Rice Nelson gave both accounts, and this guide sorts them by situation.

**When the valuable knowledge is not written down.** Nelson said this is the case in many enterprises. Pointing Claude at a document store such as Google Drive is then not the job; the job is to capture the judgment in people's heads.

*What Tribe did:* the customer was one of America's largest privately held companies, with operating principles that govern its decision-making and a team of coaches who had taught that judgment individually. Tribe codified it in a public Socratic coaching app, which Nelson called a way of democratizing access to this way of thinking. She then described the work under way: "Now we're using Claude to bring that judgment into where work gets done every day, for every employee."

**When a leader's requests for data distract the team.** Nelson admitted she is constantly tempted to send Slack messages asking for things.

*What Tribe did:* it built a go-to-market analyst, an agent made with Claude. Nelson talks to the agent instead, for instance to have data ready for an investor meeting, and the aim is to keep her team focused.

**Context for the internal build.** Tribe was planning for rapid expansion. In the year of the case study it expected fivefold growth in its team and sixfold growth in its enterprise business, with Claude helping it preserve the speed of a much smaller team as it scaled.